**A colleague told me the stock research feature in the LSEG plugin for Claude pulls in IBES estimates. Is she right, and what else goes into it?**

She's right. The Equity Research workflow of the LSEG plugin for Claude generates a research snapshot, and IBES consensus estimates are one of its four inputs. The other three are historical fundamentals, price performance and macro context. The workflow combines all four into an investment thesis. Equity Research is listed in the plugin's Equities & Derivatives group, alongside the Option Volatility workflow.